**Looking up one Claude Tag channel from its Slack identifiers**

A caller who knows a channel by its Slack identifiers can check whether it is set up for Claude Tag without paging through a list. An empty `data` in the response means the channel is not set up, and otherwise `data` contains that one channel. Sending `limit` or `page` on this request has no effect. The lookup is done in Anthropic's beta API by adding `slack_channel_id` to a List Slack Channels request:

```
GET /v1/organizations/claude_tag/slack_channels
```